**Growth that will hit a monthly ceiling nobody set**

Sign-ups for a gardening advice app doubled, and its developer projects that Claude spending will reach a monthly ceiling around the third week, although nobody on the team configured one.

The ceiling comes from the usage tier. On Claude Models on Google Cloud (Anthropic managed), the Claude API run by Anthropic and reached through a Google Cloud project, the Start, Build, and Scale tiers each carry a monthly spend cap. At the cap, API usage pauses until the next month.

Requesting higher limits raises the cap, or restores access sooner after a pause. The developer clicks **Request higher limits** on the Claude Console's **Rate limits** page and asks for a higher cap in the use-case field. Organizations with HIPAA readiness, zero data retention (ZDR), or customer-managed encryption keys (CMEK) contact their account representative or sales instead.